By day, a developer at a freight brokerage retypes the company's report layout and lane-profitability steps into prompts. At night she does the same for her own side project, reminding Claude how she structures code and deploys it.

Agent Skills fit both habits. A Skill is a folder of instructions, scripts and resources that is uploaded to a workspace and then listed in the `container` parameter of a Messages API request, together with the code execution tool.

Organizations use Skills to apply brand formatting to documents, to structure notes and reports around company templates, and to run company-specific analytical procedures. The brokerage's layout and profitability steps belong in this group. Individuals use them for custom document templates, specialized data pipelines, and conventions for code generation or deployment, which covers the side project. Custom Skills are accessible to their whole workspace, so her personal one should not go in the brokerage's.